**Finding a Request or Integration Tool in the DataGrail Plugin**

DataGrail's plugin for Claude uses agentic workflows, in which Claude works through a task with tools, to automate privacy operations. Data subject reporting is one task that DataGrail gives as an example, and syncing ticket status information into other project tools is another. DataGrail says the result is privacy run as a connected, high-impact operational system. The steps below locate the tools whose names refer to requests, tickets and integrations.

1. Start with tickets. Two tool names mention them: `search_tickets` and `get_ticket_activity_log`.
2. Look next for privacy requests. The names are `get_privacy_request_center` and `get_request_policies`.
3. For opt-outs, the name to find is `search_opt_outs`. That completes the five tools for privacy requests and tickets.
4. Turn to the integration catalogs, where two similar names need care. One is `fetch_integration_catalog`, and the other is `fetch_configured_integration_catalog`.
5. Distinguish a second close pair. The plugin has both `fetch_available_integrations` and `fetch_my_integrations`.
6. For integration errors, find `fetch_integration_errors`.
7. Finish with `fetch_privacy_request_integration_stats`, whose name mentions both privacy requests and integrations.

Steps 4 through 7 cover the six integration tools, each of which begins with "fetch." The five request and ticket tools in steps 1 through 3 begin with "get" or "search" instead, so the opening verb alone separates the two groups.